`client.beta.organization.spend_limits.increase_requests.list` is the Python SDK method that retrieves spend limit increase requests, which are members' requests for a higher spend limit. Passing `status=["pending"]` keeps those awaiting admin action, and `limit=50` sets the page size. The result can be iterated in a `for` loop, where each item exposes `id` and `status`. The method uses the Spend Limits API, so it works only for Claude Enterprise organizations and needs an Enterprise Admin API key with `read:spend_limits`.

```python
import anthropic

client = anthropic.Anthropic()

increase_requests = client.beta.organization.spend_limits.increase_requests.list(
    status=["pending"], limit=50
)
for increase_request in increase_requests:
    print(f"{increase_request.id}: {increase_request.status}")
```